An accountant at a mining company notices that a consolidation already in effect groups entries by day, while he needs them grouped by month. He asks Claude to change it. The consolidation is a TRES Finance rollup rule, which aggregates repetitive sub-transactions per interval, and what can be changed depends on its status.

According to the tres-rollup-rules skill in the TRES Finance plugin for Claude Code, the TRES Finance MCP connector offers no edit for an active rule, so his rule must be recreated. Removing the old active one requires TRES support. A PENDING rule is more flexible: it can be edited by passing its top-level `ruleId` in the request, or deleted and recreated. The skill still prefers creating new rules and edits a pending one only when the user explicitly asks, because pending rules may be auto-approved after a delay and an edit can race with activation.